**Why a calendar app gets "title" when it asked for "name"**

Suppose a calendar app asks Claude Opus 5, through the Claude API, to pull an event's name and date from an email. The code expects fields called `name` and `date`, yet some replies call the first one `title`. This can happen when JSON is requested only through prompt wording. The remedy is to describe both fields in a JSON schema and send it with the request, then verify that the reply was finished rather than stopped early. Sending a schema this way is the feature called structured outputs.